Homeowners describe renovation problems to a hardware store's advice bot over dozens of turns. The bot runs on Microsoft Foundry (hosted on Azure), and when a request is refused, the developer's workaround resends everything to a different model. Each model has its own prompt cache, so the conversation is written again, and writes cost more than reads.

Fallback credit addresses this cost. It is in beta on Microsoft Foundry (hosted on Azure) through the Messages API, with four models: Claude Opus 5.5, Claude Opus 5, Claude Sonnet 5.6 and Claude Sonnet 5.5. It is not available with Managed Agents.

To use it, send the `fallback-credit-2026-07-01` beta header on the first request and the retry, and add the refusal's `fallback_credit_token` to the retry. The credit covers only what the first model read from its cache, and the retry must repeat the prompt, tools and thinking blocks exactly.